**Could we try Anthropic's HIPAA configuration with one team first and have our Primary Owner switch it off if it doesn't suit us?**

Neither part of that plan works. The HIPAA configuration, which brings Claude Code and Claude Cowork running locally under Anthropic's business associate agreement (BAA) on HIPAA-ready Claude Enterprise plans, applies to the whole organization, so it can't be limited to a single team. The Primary Owner is the one who applies it, after the organization's Anthropic account team makes it available on request, but the Primary Owner can't remove it.